# Code review: a Python formatter for GitHub activities from the Claude Compliance API

The function under review formats items from the `data` array of `GET /v1/compliance/activities`.

```python
def describe(a):
    t = a.get("type")
    if t in ("github_app_installation_linked", "github_app_installation_unlinked"):
        return f"{t} {a['github_account_login']} app={a['github_app']}"
    if t == "github_app_link_allowlist_updated":
        return f"allowlist +{len(a['github_account_ids_added'])}"
    if t == "github_token_import":
        return f"token {a['token_fingerprint_sha256']}"
```

**1. Use the required installation field.** On the link and unlink activities, `github_installation_id` (GitHub's numeric ID for the installation) is required. `github_account_login` and `github_account_type` ("Organization" or "User", as reported by GitHub) are optional, so `a['github_account_login']` can raise `KeyError`. Use `.get()`.

**2. A missing `github_app` is normal.** The field is set only for the Claude Approvals GitHub App, as `claude_approvals`. When it is absent, the installation belongs to the Claude GitHub App. The schema also allows `"unspecified"` and null.

**3. The allowlist branch drops information.** `github_app_link_allowlist_updated` covers turning the organization's allowlist of GitHub accounts for the Claude GitHub App on or off, as well as changing its accounts. Print the required boolean `enabled`, the state after the update. Both `github_account_ids_added` and `github_account_ids_removed` are optional arrays of numeric GitHub account IDs, with at most 1,000 entries each, so default them:

```python
added = a.get("github_account_ids_added", [])
removed = a.get("github_account_ids_removed", [])
```

**4. The fingerprint is empty.** On `github_token_import`, which records an attempt to import a personal GitHub access token for Claude Code, `token_fingerprint_sha256` is not populated. Show `github_username` (when known) and the `granted_scopes` string (when available) instead, allowing for null.